How many links should a piece of search-optimized marketing content carry? One published guideline says 1-2 should lead outward to authoritative sources, and 2-3 should lead to related content on the same site. The first group are external links and the second are internal links. Both numbers come from the on-page SEO checklist in the content-creation skill, part of the marketing plugin in Anthropic's knowledge-work-plugins repository.